**No need to nudge the agent every thirty seconds**

At a catering company, an agent on Claude Managed Agents gathers supplier quotes through slow tools. The developer planned a timer that sends "anything yet?" messages, worried that the agent wouldn't notice finished work on its own.

The session uses async tools, a beta feature on select models enabled by creating the session with `async_tools` set to `{"type": "enabled"}`. Here the agent calls tools through short scripts that Anthropic's servers run, and its wait ends on any of three triggers:

- A script gives output.
- A script ends.
- A message arrives.

A message is only one of them, so script progress wakes the agent without the timer. Waking doesn't guarantee a reply, though. After any trigger the agent can respond, start more scripts (to query another supplier, for instance), or wait again.